# Comparison: three interfaces in the Zoom plugin's breakout room guide

Inside the anthropics/knowledge-work-plugins GitHub repository, the partner-built Zoom plugin for Claude has a skill named zoom-apps-sdk. One of that skill's example guides deals with breakout room integration: how to detect breakout rooms, follow room changes and keep state in sync across rooms. Its code touches three separate interfaces.

| Interface | Role in the guide |
|---|---|
| Zoom Apps SDK | Detects room changes |
| The app's own backend | Syncs state across rooms |
| Zoom REST API | Creates and manages breakout rooms |

**The SDK.** The example imports `zoomSdk` from the package `@zoom/appssdk`. It calls `zoomSdk.config()` with `version: '0.16'` and a capabilities list of `getMeetingUUID`, `getMeetingContext` and `onBreakoutRoomChange`.

**The app's backend.** For cross-room sync, the guide's recommendation is the developer's own server. When a user enters a room, the frontend POSTs two fields to `/api/room/register`. One is `roomUUID`, which carries the current `meetingUUID`, the identifier of the room. The other is `parentUUID`, the identifier of the original meeting.

**The Zoom REST API.** The guide says that an app's backend can create and manage breakout rooms through this API, and that creation requires the `meeting:write` scope. Its example sends a POST to `https://api.zoom.us/v2/meetings/${meetingId}/batch_registrants`, authenticated by an `Authorization: Bearer` header holding an access token. The body contains a `rooms` array, and each entry has a `name` and a `participants` list of email addresses, as in `{ name: 'Room 1', participants: ['user1@example.com'] }`.